**Getting a registered bucket to `available`**

After you create a Google Cloud Storage bucket for customer-owned storage under Enterprise Frontier Safeguards (beta), Anthropic has to verify the setup. Its record of the bucket, called an External Storage, changes to status `available` only if every check succeeds. You request that verification through the Claude Admin API with a bodyless request that names the record's ID. In the Python SDK, the method is `client.beta.organization.external_storage.activate`:

```python
client = anthropic.Anthropic()

storage = client.beta.organization.external_storage.activate(
    "estrg_01SDCCSbTxrXDpWc1phhtcfK"
)

print(f"status: {storage.status.type}")
```